Tomás, a demand planner at a snack maker, has to explain to his director how today's working forecast differs from the version that was locked earlier. He needs the actual differences, not a general impression that numbers moved.

The TrueGradient Planning Analysis plugin, listed in the Claude plugin marketplace, has a skill for this called `truegradient-forecast-change`. It compares two TrueGradient forecast families and reports exactly what changed. One example pair of families is the frozen baseline versus the current operational forecast, which is the comparison Tomás has in mind.

The comparison happens within one experiment, so the two families he asks Claude about need to belong to the same TrueGradient experiment. The plugin requires the TrueGradient connector, published in Claude's connector directory, and its listing says answers come from final, approved TrueGradient data only.